`event_delta` is an incremental update to an event that is still being streamed in Claude Managed Agents on Amazon Bedrock (beta), sent only on connections that opt in via `event_deltas`. Deltas are best-effort and may stop early. The complete content comes in the buffered (final) event whose id equals the delta's `event_id`. If the model request ends early through an error or interrupt, no buffered event is produced, and the terminal `span.model_request_end` closes the preview.